**Q: How do I stop a Claude Code loop from burning tokens without ever settling on an answer?**

Spell out the success and stop criteria. The Claude Code article "Loop engineering: Getting started with loops" names this as one of the boundaries that hold token usage in check: be specific about what finished work looks like, so Claude reaches the solution sooner, "but not too soon." One example from the article pairs a measurable target with a cap on attempts:

```
/goal get the homepage Lighthouse score to 90 or above, stop after 5 tries.
```

The score of 90 tells Claude when it is done, and the five-try limit ends the loop if it never gets there.